Before his desktop assistant sends any request to a Model Context Protocol (MCP) server, Kwame wants proof that the server really is the one its name suggests. For now he keeps a hand-edited allowlist and suspects that this idea deserves a community-wide answer.

Server identity, attestation and admission are in scope for the MCP Security Interest Group. The group works on requirements for establishing that a server is what it claims to be before a client dispatches to it. That work includes signed assertions, trust roots, and the boundary between verification done at the protocol level and verification done at the registry level. Kwame can describe his allowlist and its gaps in `#security-ig` on the MCP Contributors Discord. The group vets such proposals and routes validated work to the Working Group or SEP (a numbered MCP proposal) that owns it.